Each Monday, a school district's tool asks an agent to compile bus ridership numbers into a single clean dataset. The request goes in as a chat message, and whatever comes back first is what the planners get, gaps included.

This session has one deliverable, and in Claude Managed Agents (beta) such a session should start with a `user.define_outcome` event rather than a `user.message`. The rule covers any single artifact, report, PR or dataset. The event carries a `description` of the task and a required `rubric`, and a separate grader then scores each iteration and sends gaps back for revision.

If the planners have no rubric, the developer drafts a starter one from the task description, with criteria such as "CSV has a numeric `riders` column", and marks it for tuning. Conversational sessions are different and keep using plain `user.message`.